# Comparing the Three Isolation Tiers in Reg Monitor

The `reg-monitor` directory in Anthropic's claude-for-legal repository is the Managed Agent cookbook for `POST /v1/agents`, built from the same material as the `reg-change-monitor` Claude Code agent and the `reg-feed-watcher` and `policy-diff` skills in the regulatory-legal plugin. Its security design starts by classing all regulatory feed content as untrusted input, whether it is a Federal Register entry, an agency RSS post or a paid feed alert. Work is split across three tiers.

| Tier | Touches untrusted documents? | Tools | Connectors |
|---|---|---|---|
| `feed-reader` | Yes | `Read`, `Grep`, `WebFetch` only | None |
| `materiality-filter` / orchestrator | No | `Read`, `Grep`, `Glob`, `Agent` | gdrive (orchestrator only) |
| `digest-writer` | No | `Read`, `Write`, `Edit` | None |

The tiers also differ in what they hand on.

- **`feed-reader`** is the single worker exposed to feed text. What it returns is JSON that is length-capped and validated against a schema.
- **`materiality-filter`** computes over that JSON and the regulatory-legal configuration stored on disk. It has neither MCP nor web access, and the gdrive connector in its tier belongs to the orchestrator alone.
- **`digest-writer`** holds write access. It creates `./out/reg-digest-<YYYY-MM-DD>.md` and emits a `handoff_request` asking for Slack delivery.

Sending falls outside the agent, which is designed not to post Slack messages itself. The orchestrator routes the request to a Slack send worker, taking the channel from the configuration's House style → Reg digest field. If that field is empty at the first scheduled run, the handoff dead-letters. A team that prefers email or Confluence changes the handoff target in the orchestrator allowlist.